An IT administrator is about to let hundreds of employees share automations with each other. He has two questions: can a shared automation show someone data they could not otherwise see, and who signs off on edits?

Brainlabs addressed both in its Claude Cowork deployment, handling security and governance cautiously and in stages, according to Anthropic's case study. Data stays isolated by design, because a skill (one of the agency's reusable automations) only pulls what the person running it is already authorized to access. A colleague who runs someone else's skill gets results limited to their own permissions. On edits, every skill has a designated owner who reviews and approves changes before they go live. The media agency set it up this way so that quality and access controls keep pace as the library grows.